**Prompt chaining on the Claude API: definition and remaining uses**

Prompt chaining means dividing one task into a sequence of API calls. Current Claude models, including Claude 4.6 and later, need it less often for reasoning, because adaptive thinking and subagent orchestration (Claude delegating work to specialized subagents) let Claude carry out most multistep reasoning internally. Explicit chaining keeps its value in two situations: when a developer has to inspect the intermediate outputs between steps, and when the work must follow a specific pipeline structure that the application enforces.